**Q: Writing an onboarding note for my team. Can someone give me a "when to use which" for the Claude for commerce slash commands in Claude Code?**

Claude for commerce is Anthropic's open-source blueprint for shopping and merchant agents, and its Claude Code plugin has four commands. Match them to your situation:

- **No agent yet:** `/scaffold-commerce-agent` creates a new one.
- **An agent that needs one more flow:** `/add-commerce-flow` adds it.
- **No eval suite:** `/author-commerce-evals` builds one.
- **An agent you already run:** `/review-commerce-agent` compares it with the reference and converts the parts you pick.

Between them, the four cover the path from nothing to a tested agent. A new project might scaffold first, add flows one at a time, and then build the eval suite.